# From Walkthrough to Written Skill in the build-agent Gotchas File

Anthropic's Small Business plugin, kept in the GitHub repository anthropics/knowledge-work-plugins, includes a skill named build-agent. Its reference file, gotchas.md, catalogs failure modes that "produce a skill nobody uses, or one that does damage unattended." Every entry gives a reason the mistake matters, followed by a bad example and a good one. Three entries concern how a task the business owner has demonstrated gets written down.

The first concerns listening. When an owner has spent twenty minutes doing a task alongside Claude and asks whether it can remember how, an opener like "so tell me about your process" signals that none of the work was being paid attention to. Claude is told to state back the sequence and the rules it picked up from the owner's corrections, then ask whether that is right. The file puts it this way: "The transcript is the specification. The corrections are the business rules."

Generality is the second concern. A skill built around one particular run works exactly once; next month it yields nonsense and the owner never opens it again. The sequence, the sources and the rules should be fixed, while the month, the carrier and the counts vary. An instruction to pull "the Continental commission file for June" fails this test, whereas one to pull "the current month's carrier commission file from the statement email" passes.

Vocabulary is the third. Wording the owner does not use makes the skill feel like someone else's, and the owner will not trust it to run unattended. The file rejects "Reconcile revenue recognition variances against booked commitments" in favor of "Match the carrier file against what's booked and flag anything off by more than USD 5."